Two of 12 tools on a Claude marketplace listing for Intuit API integrations have QuickBooks in their names. One ends in search, `Intuit_quickbooks_api_search`, and the other ends in describe, `Intuit_quickbooks_api_describe`. Both come with the Intuit Developer plugin, whose onboarding flow toward a first QuickBooks API call includes API discovery, endpoint details and first request generation.